Short test messages all passed, so a programmer at a board game publisher left his Python handler reading a fixed 4 KB of each call from Anthropic. Real transcripts can be megabytes.

This starter AI security server for Inference hooks (Claude Enterprise organizations only) drains the whole body by `Content-Length` before answering:

```python
from http.server import BaseHTTPRequestHandler, ThreadingHTTPServer


class VerdictHandler(BaseHTTPRequestHandler):
    protocol_version = "HTTP/1.1"

    def do_POST(self):
        self.rfile.read(int(self.headers.get("Content-Length", 0)))
        verdict = b'{"action": "allow"}'
        self.send_response(200)
        self.send_header("Content-Type", "application/json")
        self.send_header("Content-Length", str(len(verdict)))
        self.end_headers()
        self.wfile.write(verdict)


ThreadingHTTPServer(("", 8000), VerdictHandler).serve_forever()
```

After the read, `do_POST` sends status 200, sets `Content-Type: application/json` and `Content-Length`, and writes the allow verdict. Setting `protocol_version = "HTTP/1.1"` keeps the connection open between verdicts. The server allows everything, whether signed or not, so signature verification has to be added before enforcement.